A wedding photographer's archive tool uses an agent on the Claude API to rename exported images and sort them into folders by event. Its test script confirms that every expected file ends up in the right folder. Nobody notices that one configuration also renamed files in the `originals` folder, which it was told to leave alone, or that it needed hundreds of tool calls for a small album.

An end-state eval runs the task in a disposable workspace and scores the result with code, and it has to cover restraint along with success. Success checks confirm that tests pass, any diff applies cleanly, and the expected files, rows or values exist. Restraint checks confirm that nothing off-limits was touched and that step and tool-call counts stayed within budget. For this tool, the script would compare `originals` before and after the run and count the calls made.